A campsite-booking bot runs as a short-lived function: each camper message starts a fresh process. The developer would like something that tracks response ids and resends history after failures without hand-written logic.

For message threads (a Messages API beta that holds a conversation on the server briefly), the SDK offers a thread helper, created in Python with `client.beta.messages.thread(...)`. It builds each request, adds the `message-threads-2026-08-12` beta header, keeps the full conversation, and replays it when the API can no longer continue the thread.

The catch for this bot is where that conversation lives. The helper holds it in memory while the helper object exists and saves it nowhere else, so it disappears when the function exits. Because a booking chat has to outlive the process, the bot must write every message to its own store.